**Q: I'm new to building MCP clients. I keep seeing an Mcp-Name header in examples. What goes in it, and when do I have to send it?**

`Mcp-Name` identifies the thing your request targets. Under SEP-2243, the Model Context Protocol (MCP) proposal created on 2026-02-04, its value is copied from the JSON-RPC body, either from `params.name` or from `params.uri`.

On the Streamable HTTP transport, POST requests must include it for three methods: `tools/call`, `resources/read` and `prompts/get`. A tool call or prompt request supplies its `params.name`, such as `get_weather` or `code_review`, while a resource read supplies its `params.uri`. You send it alongside `Mcp-Method`, which every request and notification carries. SEP-2243 is Final and kept as a historical record, so the current MCP specification has the last word.